**Data handling for `/v1/agents`, `/v1/sessions` and `/v1/environments`**

Requests that go to `/v1/agents`, `/v1/sessions` or `/v1/environments` fall under one set of data handling terms, and those terms give no HIPAA eligibility. Every sub-feature is covered by that exclusion, so mounting a GitHub repository in a session is not HIPAA eligible either. The product behind these three endpoints is Claude Managed Agents, currently in beta.